**`IZoomVideoSDKPasswordHandler`**

`IZoomVideoSDKPasswordHandler` is the handler passed to `onSessionNeedPassword` and `onSessionPasswordWrong` in the Zoom plugin's Linux Video SDK example. It offers two ways forward for a password-protected session: `inputSessionPassword(...)` supplies or retries a password, and `leaveSessionIgnorePassword()` leaves the session. The example has both calls commented out, so as written it only logs the event.

```cpp
void BotDelegate::onSessionNeedPassword(IZoomVideoSDKPasswordHandler* handler) {
    printf("[EVENT] Session requires password\n");
    // Provide password if available
    // handler->inputSessionPassword("password");
    // Or leave without password
    // handler->leaveSessionIgnorePassword();
}
```